Claude Opus 5.6 is the primary model that Claude Code uses on Amazon Bedrock when no pinning variables (the `ANTHROPIC_DEFAULT_*_MODEL` environment variables) are set. In a `us-*` region on the Invoke API, its ID is, for example, `us.anthropic.claude-opus-5-6`. One exception applies on the Invoke API: your region can keep you on an older model version. Opus 5.6 also has data retention requirements on Amazon Bedrock, so review them before you deploy.